Accessibility is something AI does not get right by default, warns the Claude Academy course "AI Fluency for Builders". The course prescribes two steps for builders in response. First, specify accessibility when describing what AI should build. Second, audit what comes back. The warning appears among the key takeaways of Lesson 7, "Discernment for user experience", whose exercise also has learners run a quick accessibility audit and document what AI missed.